**How to turn on 30-day data retention for a Claude Console Workspace**

These steps apply to organizations on the Claude API that use zero data retention (ZDR) and want one Workspace to retain data for 30 days.

*Check two things first.*

- Your role in the organization must be Admin, Owner, or Primary Owner. Workspace members with other roles can view the setting but can't change it.
- The Workspace must be one other than the default Workspace. Retention for the default Workspace is managed at the organization level, so create a new Workspace if you have no other suitable one.

*Change the setting.*

1. Log in to the Claude Console.
2. Open the **Data retention** page at platform.claude.com/settings/privacy.
3. Use the dropdown menu at the top of the page, which lists the organization and its Workspaces, to select the Workspace.
4. Choose "Standard data retention (30-day retention)" and click "Save."
5. Read the terms in the confirmation dialog and accept them.

Step 5 is required. Clicking "Save" alone doesn't enable retention, because retention turns on for the Workspace only after the terms are accepted. Your acceptance acknowledges that Section F of the Service Specific Terms applies to this Workspace and supplements your organization's agreement with Anthropic.

*Know when it takes effect.* New requests are covered right away, although in rare cases the change takes up to an hour. It isn't retroactive: only requests sent after you turn retention on fall under it.